`financial-assistant` is the single Claude Managed Agent in the copilot-kit-ag-ui quickstart, a finance chat app in the anthropics/claude-quickstarts repository. It runs on `claude-fable-5` and has the built-in toolset of bash, files and web search, which lets it pull current rates and run real calculations in its own workspace. Anthropic hosts both the agent loop and the container. Because Managed Agents sessions keep the conversation state on the server side, each run sends only the newest user message.